Auto-review in Claude Science, which has Claude check its work after an analysis in which it ran code, has limits on both coverage and frequency. The review can miss things and doesn't check outside sources. It can't always open files on the user's own compute, such as a connected cluster, and it may cover only part of a very long analysis. It runs at most once per message sent and up to 20 times per chat in 24 hours.